**An export row with additions, nothing richer**

So that a diagnosed breakdown can sit beside exported downtime events, its record starts from the same fields as an MES downtime export row and only adds diagnosis fields to them. The stoppage part is identical to an export row, the diagnosis part is purely additive, and the choice not to build a richer object was deliberate. This design is set out in `downtime-record.md`, the contract in the claude-for-manufacturing plugin that links the `breakdown-diagnosis` and `daily-production-report` skills.